Aiko maintains an internal wiki for a game studio and writes a small generator that turns a form into "ask Claude about this repo" links for phones. Her tool joins the words of the prompt with plus signs, and she wonders whether that is the right format.

For links to `https://claude.ai/code/new`, which open a prefilled Claude Code session page in the Claude mobile app, it isn't. Every parameter value has to be URL-encoded, and a space is written as `%20` rather than `+`. The prompt "Review the save system" therefore becomes:

```text
https://claude.ai/code/new?q=Review%20the%20save%20system
```

The rule covers each value in the link, whether it belongs to `q`, `repo`, `branch`, `mode`, or `model`. Aiko changes her generator so that spaces come out as `%20`.